**An instant "streaming is required" error, and no outgoing request in my logs**

*`client.Messages.New()` in Go fails immediately with `streaming is required for operations that may take longer than 10 minutes`. I see no HTTP traffic. Is the Claude API rejecting me?*

The Claude API never saw the call. That error is produced by the Anthropic Go SDK on your side. For a non-streaming Messages request, the SDK uses your `MaxTokens` value to estimate how long the request could take. When the estimate comes out above 10 minutes, it declines to send the request and returns the error you quoted, which explains the empty logs.

The recommended fix is to call `client.Messages.NewStreaming()`. Passing a non-zero `option.WithRequestTimeout()` to the client or the request also prevents the error.